**Two minutes, or longer?**

Memory store files in idle sandboxes need a chance to be saved before a self-hosted Claude Managed Agents stack on Docker Compose restarts for a new or changed file store (the storage behind the preview Files API). Begin by halting clients and verifying, in a different terminal, that no session shows `running`. After that, 2 minutes is the required pause unless you configured an idle variable. If you did, pause 1 minute beyond the value of `CMA_SANDBOX_MAX_IDLE`.